# Questions and Answers: Shipping a Claude Code Plugin with MCP

These answers follow the `mcp-integration` skill from the plugin-dev plugin in anthropics/claude-plugins-official. MCP (Model Context Protocol) is how a plugin exposes external services as tools in Claude Code.

**In what order does the work happen?**
The skill's workflow has nine steps. It opens with choosing a server type (stdio, SSE, HTTP or ws), creating `.mcp.json` at the plugin root, and using `${CLAUDE_PLUGIN_ROOT}` for all file references. Next come documenting required environment variables in the README, testing locally with `/mcp`, and pre-allowing MCP tools in relevant commands. It ends with handling authentication (OAuth or tokens), testing error cases such as connection failures and auth errors, and documenting the integration in the plugin README.

**When should the integration be tested, and with what?**
The skill says to test before publishing. It names the `/mcp` command, which lists servers, and debug logging:

```bash
claude --debug
```

**Can error handling be left out?**
No. Skipping it appears on the skill's list of don'ts, and both connection errors and tool errors should be handled gracefully.

**What does the skill say about security?**
Connections should use HTTPS or WSS, not HTTP, and credentials should never be committed to git.

**What must be written down for users?**
The required environment variables and the setup need documentation; forgetting to document setup is listed as a mistake.

**Where does the skill send readers outside the plugin?**
It points to the official MCP docs at https://modelcontextprotocol.io/, the Claude Code MCP docs at https://docs.claude.com/en/docs/claude-code/mcp, and the SDK package `@modelcontextprotocol/sdk`.